Resending the prompt is the wrong response when a C# client stops receiving events from a Claude Managed Agents session (beta) in the middle of a turn. The user message goes out once. What the client replaces is the connection, by opening a new stream:

```csharp
using var stream = await client.Beta.Sessions.Events.WithRawResponse.StreamStreaming(session.ID);
```

Two kinds of interruption call for this: the enumeration can simply run out before the turn is over, or it can throw an exception. If the cause is a stalled stream, the exception type is `TaskCanceledException`.